**Writing a schema for Inference hooks content blocks**

A schema for the blocks in a Claude Enterprise Inference hooks transcript should let most fields be `null`, which is how an unknown value is sent. It should also tolerate block kinds it has never seen: your policy may look at their fields but must not reject the request over the unfamiliar kind, and only `type` is assured on them. `tool_info` on `tool_use` is optional and never `null`. The fields safe to declare non-null are `type`, a `text` block's `text`, and a `tool_result` block's `content` and `is_error`.